**Q: What does the "Compliance Archival" pattern in the Zoom plugin for Claude actually store?**

A: It archives a meeting's AI-generated content. In the partner-built Zoom plugin's AI Companion Integration guide (anthropics/knowledge-work-plugins), the pattern fetches three things in parallel with `Promise.all`: the meeting summary, the transcript and the AI Companion conversation archives. It saves them to a compliance store along with the meeting ID and an `archivedAt` timestamp:

```javascript
async function archiveMeetingAIContent(meetingId) {
  const [summary, transcript, archives] = await Promise.all([
    getMeetingSummary(meetingId),
    getMeetingTranscript(meetingId),
    getConversationArchives(meetingId)
  ]);

  await complianceStore.save({
    meetingId,
    summary,
    transcript,
    aiConversations: archives,
    archivedAt: new Date()
  });
}
```

The three helpers call Zoom's `meeting_summary`, `recordings` and `conversation_archive` REST endpoints respectively.